**Checking whether sign-in is limited to active SCIM directory members**

Sign-in through an identity provider connection can be limited to the people whom the connection's SCIM directory lists as active, with primary owners and parent organization owners as the exceptions. A change to this setting shows up in the Claude Compliance API feed (GET `/v1/compliance/activities`) as an `org_idp_connection_updated` activity whose `action` is `sso_restricted_to_scim_directory_members_changed`. Only for that action is the after-change state reported, and it appears in the boolean `sso_restricted_to_scim_directory_members`.